**The groups claim: what to keep when trimming it**

The groups claim is the list of groups that an identity provider sends to a Claude apps gateway. When trimming it to stop `431` errors, keep the groups named in these settings:

- `oidc.allowed_groups`: who can sign in
- `admin.admin_groups`: who can call the admin API with their gateway session
- `match.groups` in `managed.policies`: which policy applies to a developer
- `groups` on an upstream: which upstreams serve a developer
- `rbac_group` spend caps: which group caps apply to a developer
- `attributionProject` in Claude Code settings: the group that each developer's spend is logged under